Before rolling hands-off coding sessions out to forty engineers, platform owner Diego wants proof that Anthropic's review of each session's actions gets through to his servers.

Diego runs a Claude Code self-hosted environment (public beta, Team and Enterprise plans), where runners inside his network serve cloud sessions. He can test whether auto mode's server-side classifier review reaches them, provided that the runner and the session both use Claude Code v2.1.341 or later:

1. Start one runner, set up like the fleet, as the only runner in a test environment.
2. At claude.ai/code, start a session in that environment and select **Auto** in the mode dropdown.
3. Ask Claude to run a shell command that writes a file:

   ```bash
   touch /tmp/auto-mode-check
   ```
4. Search the runner's stdout or `--log-file` file for `auto mode server check`.

If each matching line for the session ends in `on`, the session reports that the review reached it.